The browser doesn't come back to the pet-sitting marketplace's own site after login. It lands on an address owned by the authentication vendor that the marketplace uses, and nobody on the team can edit that vendor's DNS. The founder fears this blocks the launch of Claude account login.

It doesn't. To publish a Sign in with Claude OAuth app, you prove only the homepage's domain. A redirect URI, the address that the browser returns to after sign-in, can be on another domain, such as an authentication vendor's.

Timing is the catch. Register every redirect URI that you need in the Claude Console before you click **Submit for review**. After the app is live, a new redirect URI must be on a proven domain unless it's on `localhost`, `127.0.0.1`, or `[::1]`. Sign in with Claude is in beta.